**I'm new to banking tech. If a general AI model can read a 10-K, why does Rogo think finance needs special tools?**

Strib Walker, Head of Product at the finance AI platform Rogo, told Anthropic that reading the filing isn't the hard part. General models may understand standard line items from a 10-K, he said, but they often miss nuances: which ratios matter most, which peers are appropriate, or how information should be presented. He called those details critical to professionals and able to change the interpretation entirely.

His broader point was that finance demands very bespoke tools, and that the difference between "looks right" and "is right" is enormous. What counts as right depends on context, varying by specialty, firm, industry, team, and even individual senior preferences.